**Where did `extensions.worktreeConfig` in my `.git/config` come from?**

I spotted this entry in the repo's git config and definitely didn't add it. The only recent change is that I turned on partial checkouts for Claude Code worktrees.

That change explains it. Claude Code's `worktree.sparsePaths` setting checks out only the listed directories, plus root-level files, by way of git sparse-checkout. While such a sparse worktree exists, git enables `extensions.worktreeConfig` in the repository's `.git/config`.

It's git that turns the extension on, and the file it touches is the repository's shared config. A setting like this one produces sparse worktrees:

```json
{
  "worktree": {
    "sparsePaths": [".claude", "packages/my-app", "shared/utils"]
  }
}
```